Whenever Beatriz announces a Claude training session at her state licensing board, she works from a spreadsheet of staff addresses that she updates by hand. It is always slightly wrong: new analysts are missing, and people whose accounts were shut off months ago are still on it.

As an Owner of the board's Claude for government organization, she can get the list from the organization admin portal. At the top of the **Users** page is a **Copy user email addresses** button, meant for emailing everyone in the organization. Selecting it opens a page that lists every user's email address.

Deactivated users are left out of that list, so former staff whose accounts were deactivated don't end up on her announcement. If she ever needs to reach a deactivated person, their address won't be on this page.